**What a clean PHPStan run does and doesn't tell you about Claude message code in PHP**

In the Claude PHP SDK for API version `2026-10-21`, `MessageParam` is split into one class per role: `UserMessageParam`, `AssistantMessageParam`, and `SystemMessageParam`, all in `Anthropic\Messages`. PHPStan, the static analyzer, and the PHP runtime react to old code in different places.

**Runtime failure with no PHPStan warning.** `MessageParam::with()` and `BetaMessageParam::with()` still exist and return the class that goes with `role`, but `role` is now their first parameter. An old positional call throws `UnhandledMatchError`, and PHPStan does not flag it:

```php
MessageParam::with('Hello, Claude', 'user');   // old order: throws
MessageParam::with('user', 'Hello, Claude');   // swapped
UserMessageParam::with('Hello, Claude');       // role class, no role argument
```

When `content` is a list or `role` is an enum case, the old order raises a `TypeError` instead. Calls with named arguments are unaffected. Search for positional `with(` calls by hand.

**PHPStan report with working code.** A message array whose `'role'` is a `Role` enum case still runs, but PHPStan now reports it. Write the string, such as `'user'`. The method `withRole()` is stricter: it takes only the string and throws a `TypeError` for a `Role` case. To give a message a different role, build that role's class.

**Names to update in code and annotations.**

| Old | New |
| --- | --- |
| `MessageParam\Content` | `MessageContentParam` |
| `BetaMessageParam\Content` | `BetaMessageContentParam` |
| `ContentShape` (PHPStan type) | `MessageContentParamShape` |

The beta classes live in `Anthropic\Beta\Messages`.